The OAuth 5-Minute Preflight Runbook is a checklist file in the partner-built Zoom plugin for Claude. It lives at `partner-built/zoom-plugin/skills/oauth/RUNBOOK.md` in the anthropics/knowledge-work-plugins GitHub repository. Its stated role is to be run before deep debugging so that common Zoom OAuth failures are caught fast. The plugin around it helps with planning, building and debugging Zoom integrations.